**Q: We're sharing an Agent Skill outside our team. Should I paste the full license text into the SKILL.md header?**

Keep it short instead. The `license` field in Agent Skills frontmatter is optional and specifies the license applied to the skill. The recommended value is either the name of a license or the name of a license file bundled with the skill. For a named license, one line does it:

```yaml
license: Apache-2.0
```

When the full terms live in a file that ships with the skill, point to that file:

```yaml
license: Proprietary. LICENSE.txt has complete terms
```

In the second form, the complete wording stays in `LICENSE.txt` and the frontmatter only refers to it. A `SKILL.md` without any `license` field is still valid.